# Touch or leave alone: rules of restraint when a cloud link fails

Fixing a failed link in Anthropic's Verification Portal for Claude Platform sometimes means removing something and sometimes means changing nothing. The stage at which linking failed tells you which.

## Remove: a Reader role granted outside the portal's commands

This applies on Microsoft Azure when linking shows “Couldn’t verify access” and none of the causes that the portal lists fits. If someone gave Anthropic's app the Reader role another way, for example in the Azure portal, delete that role assignment. A subscription owner then reruns the second of the Verification Portal's two commands.

## Ask: an AWS resource control policy

At the same stage on AWS, the check is a question for your AWS admins: does a resource control policy stop principals outside your AWS organization from assuming roles?

## Leave alone: an Azure setup that passed verification

Once the portal has verified a subscription, the Azure side stays as it is, even though the link didn't complete. For “This subscription couldn’t be linked”, pass the subscription ID to your Anthropic account team.

## Don't repeat: linking when you serve your own customers

A verified but unlinked Azure subscription shouldn't be linked again if your own customers use Claude through your product. Contact the account team, whatever the message says.

## Don't switch: organizations, to find a button

“You have view-only access here” comes with a page that lacks **Link account**. Moving to a different organization to get the button leaves you with a link that you can't move afterward. The person to ask is an admin of all the organizations linked to yours in the portal. Anthropic support is the alternative.